The `[path]` argument of `claude plugin tag`, the Claude Code command that creates a git tag for a plugin release, names the plugin directory. Omit it and the command uses the current directory. From that directory, the command walks up the tree until it reaches a `.claude-plugin/marketplace.json` that lists the plugin, and it treats that listing as the plugin's marketplace entry.

```bash
claude plugin tag [path] [options]
```